**Every service we run exports to our OpenTelemetry collector over gRPC. Can Office agents do the same?**

They can't. Office agents send telemetry to a custom collector via OTLP/HTTP, meaning the OpenTelemetry protocol carried over HTTP, at this address:

```
{your_url}/v1/traces
```

Here `{your_url}` is the base URL you configure for the collector. gRPC isn't supported because the add-in runs in an Office WebView. In Claude Enterprise organizations that sign in through OAuth, a gRPC setting is rejected at configuration time. Your collector needs to accept HTTP-based OTLP at the `/v1/traces` path, whether you are a Claude Enterprise organization or a direct-provider deployment on Amazon Bedrock, Google Vertex AI, or a gateway.